**Every Claude example I've seen in Go or Python loops over content blocks to print the answer. Surely Rust needs that loop too?**

The Anthropic Rust SDK lets you skip it: `message.text()` gives you the response text to print directly. The full Messages API call makes a user turn with `MessageParam::user`, assembles the parameters with a builder, and awaits the result:

```rust
let question = MessageParam::user("What rhymes with orange?");
let params = MessageCreateParams::builder()
    .model(Model::ClaudeOpus5_6)
    .max_tokens(1000)
    .messages([question])
    .build();
let message = client.messages().create(params).await?;

println!("{}", message.text());
```

This code belongs inside an async `main` where `client` was created with `Client::from_env()?`. `Model::ClaudeOpus5_6` selects the `claude-opus-5-6` model.